# Claude Enterprise Billing: Questions from a Finance Team

**What are we paying for?**
Under a typical Claude Enterprise agreement there are two components: a per-member platform fee and pooled consumption. Consumption is measured in tokens, the small chunks of text that Claude counts as it reads and writes.

**Are those terms the same for every customer?**
They describe the typical case. Check your organization's contract, which is the source of truth for your billing terms.

**When is consumption charged?**
The answer depends on how the plan was purchased. With a sales-assisted contract, consumption bills monthly in arrears, so the charge follows the usage. With self-serve Enterprise, you prepay credits.

**What happens when prepaid credits are used up?**
Usage on self-serve Enterprise pauses once the credits run out.

**How do we get usage and cost figures into our own systems?**
Use the Analytics API. It pulls the same usage and cost data that the other Claude Enterprise analytics surfaces show, and it does so programmatically, into your own finance tooling. It is the right surface for reconciliation and for chargeback.

**Who can set that up?**
A Primary Owner of the Claude Enterprise organization generates the key for the Analytics API, so ask that person for it before scheduling the integration work.